A small studio runs a text adventure game whose narrator is built on the Claude API. After a routine release, spending rises. The team's habit in such cases is to tweak the prompt at random until the bill settles.

Three core prompt-caching practices replace that guesswork. First, re-verify cache health after every change, not just at setup; a routine release counts as a change. Second, know what a healthy cache loop looks like in the usage fields of responses, so that a deviation is recognizable. At minimum, `cache_read_input_tokens` should be nonzero. Third, when cache reads drop, hunt down the specific invalidator, the particular thing that stopped the cache from being reused.

For the narrator, the team compares cache reads before and after the release. If reads fell, they examine what the release altered, such as dynamic content entering the cached prefix or a changed model or effort setting.